**Cloud provider credential failures in Claude Code, by symptom**

Problems with cloud provider credentials fall under authentication errors in Claude Code.

- Stale or bad credentials: `AWS credentials expired or invalid`, `Google Cloud credentials expired or invalid`.
- Failed authentication: `AWS authentication failed`, `Google Cloud authentication failed`, `Microsoft Foundry authentication failed`.
- Credentials that do not load: `Could not load AWS credentials`, `Could not load Google Cloud credentials`, and `Could not load the default credentials`, the last one on Google Cloud's Agent Platform.